**Effort setting or prompt wording: which should steer thinking?**

*I've always controlled Claude's behavior through prompt engineering. For adaptive thinking, should I just keep rewording until it thinks the amount I want?*

Reach for effort before wording. Effort is the setting that governs how often and how deeply Claude reasons under adaptive thinking, the mode in which Claude picks its own thinking depth per request. Its levels (`low`, `medium`, `high`, `xhigh`, `max`) are calibrated, while prompts are sensitive to the exact words you choose.

Prompt guidance still has a place when Claude thinks too much or too little at your chosen level. If a phrasing changes nothing, replace it with a more direct one. On Claude Fable 5.2, Claude Sonnet 5.5, and Claude Haiku 5.5, prompting doesn't reliably cut thinking, so lower the effort there.